An insurance operations analyst is setting up Claude to draft claim summaries in a precise format. He has a long procedure document and forty strong sample summaries, but he has been pasting in only three samples to keep each request small. He wonders whether using all of them is practical.

Anthropic lists detailed instruction sets as a use case for prompt caching, the feature that caches frequently used context between API calls. The idea is to share extensive lists of instructions, procedures and examples to shape Claude's responses. According to Anthropic, developers often include just a few examples in a prompt, but with caching they can get even better performance by including dozens of diverse examples of high-quality outputs. The analyst can put his procedures and his varied, high-quality samples in the prompt and cache them.